A sales manager runs calls on several video conferencing services and keeps losing track of what prospects said weeks earlier. He wants something that captures each conversation and lets him find it again later. While reading the MeetGeek entry in the Claude marketplace, he learns what the product behind it does. According to that listing, MeetGeek.ai is an AI-powered meeting assistant that records, transcribes and analyzes meetings across major conferencing platforms. The listing says the result is conversations turned into "searchable, actionable knowledge." For the manager, recording and transcription address the lost details, and searchability addresses finding them again. These descriptions are the listing's own claims, and it does not name the individual conferencing platforms that MeetGeek.ai covers.